Devon sells coffee beans and brewing gear online and wants to know which customers have stopped buying. His first idea is to sort everyone by days since last order.

The review-reputation skill in Anthropic's Small Business plugin warns against that sort. A list ordered by longest gap fills with annual customers who are perfectly happy and one-time buyers who were never coming back. The owner works the top of the list, finds it worthless, and stops using it.

The skill tells Claude to measure each customer against their own median interval, meaning the middle value of the gaps between that person's orders, and then to rank by past value. A customer's silence is thus judged against that customer's own habit. The skill's gotchas file holds that fifteen names the owner will actually call beat two hundred they won't.